Rather than adding employees to a Zoom Team Chat channel one at a time, Yusuf, a systems administrator at a retail chain, wants to add and remove whole groups. He looks for a non-admin permission to do this and finds none.

The granular OAuth scopes reference in the Zoom plugin for Claude, a partner-built plugin in anthropics/knowledge-work-plugins, maps each Zoom API endpoint to its permission strings. For the group-based channel endpoints it lists only scopes ending in `:admin`:

| Endpoint | Scope |
|---|---|
| List channel members (Groups) | `team_chat:read:list_groups:admin` |
| Invite channel members (Groups) | `team_chat:write:groups:admin` |
| Remove a member (group) | `team_chat:delete:group:admin` |

The resource name changes from row to row: `list_groups` for reading, plural `groups` for inviting and singular `group` for removing. Yusuf's app requests all three admin scopes to list, invite and remove groups.